Two AWS-side credentials let a self-hosted worker connect to Claude Managed Agents on Claude Platform on AWS. One is AWS IAM with SigV4 signing; the other is an API key created in the AWS Console. A team moving workers over from first-party Claude Managed Agents should watch which console issued the credential, because environment keys generated in the Claude Console do not work against the Claude Platform on AWS endpoint.